**Design Note: Building Tool Result Parts for Claude on Amazon Bedrock**

**Scope.** This note covers how a Python server converts Claude's tool requests into results, following the design of the `run_tools()` helper in Claude Academy's Amazon Bedrock course.

**Responsibility.** Claude asks for a tool by including a `toolUse` part in its response. `run_tools()` takes the parts of that response, works through all the tool use requests among them, and produces one properly formatted `toolResult` part per request. Its job includes wrapping everything in the JSON structure that Claude expects.

**Contents of a result.** Three pieces of information go into every `toolResult`. The tool use ID matches the request being answered. The output is whatever running the tool actually produced. The status says whether the execution ended in success or error.

**Failure handling.** A tool can succeed or fail, and the design handles both outcomes gracefully. Inside `run_tools()`, the call to `run_tool`, which executes an individual tool, sits in a try block. When the tool succeeds, the `toolResult` receives `json.dumps` of the output. When it fails, the `toolResult` receives the error text instead. Either way, the request gets a result part.

**Placement in the conversation.** Tool results enter the history under the user role. All the result parts are collected into a user message, so the return value of `run_tools()` is handed directly to the course's helper for user messages:

```python
add_user_message(messages, run_tools(parts))
```

After this line, `messages` holds the back-and-forth that Claude needs in order to write its final response.